**`<Input> needs a key`, `<Select> needs a key` and `<Button> needs a key` in Claude Code mods**

These messages concern the tree of elements that a Claude Code mod's `ui.render` hook returns for drawing. `<Input> needs a key` and `<Select> needs a key` report that the named element has no `key` prop, has an empty `key`, or has a `key` that isn't a string, as in `key: 3`. All three messages, `<Button> needs a key` included, share one fix: set the element's `key` to a non-empty string.